Leo, a warehouse supervisor, signed up for Claude Free with his work email and asked it a handful of throwaway questions. His company now has Claude Enterprise and has claimed its domain, so his personal account is closing. He has nothing worth carrying over and wants a clean slate.

"Start fresh" matches that goal. With this option, none of his existing data moves to the organization's Enterprise workspace. His personal account closes, and its data will be deleted per Anthropic's data retention practices.

To choose it, he clicks "See options" on the banner titled "Choose what happens to your personal data," shown at the top of Claude on the web and in Claude Desktop. The choice can't be undone. If he wants a copy for his own records, he can export his data from Settings > Privacy beforehand.